**Pre-Climb Checklist for Agent Evals on the Claude Platform**

Work through these items before round 1 of `/claude-api hillclimb`, the process of repeatedly editing a Claude-powered app and re-running a fixed eval. They suit agents whose scores depend on tools, files or memory.

- [ ] **The mechanism passed a live probe.** Identify what the score relies on, such as a file the agent should read, a tool it should call or a memory store it writes to. Show once that it takes effect end-to-end before believing any score. For a store, write a value and read it back by the same path the eval uses. For a tool, find it in the agent's tool list.

- [ ] **A flat result triggers a wiring check.** If the eval behaves as though the mechanism contributes nothing, examine how it is connected before deciding that the model cannot do the job.

- [ ] **Graders stay inside the fixture.** For each grader that a gate depends on, confirm that it reads the artifact the agent actually writes. Then confirm that the wall clock, pre-seeded files and host repo state cannot change its verdict. A grader that escapes its fixture is scoring the environment instead of the agent.

- [ ] **Retries are spaced and visible.** Request retries should back off with jitter and be counted, not silently absorbed. `runner-scaffold.mjs` asserts this by default, along with a check of the `model` that served the response. A runner you supply yourself has to be checked for both.

- [ ] **A manual cross-check is scheduled.** Treat any implausibly good number as a measurement bug until a hand check says otherwise, and make that check a standing step of the climb.